Signing in with Claude ships as prerelease software, in the category that Anthropic calls a Beta Service. Its use falls under your agreement with Anthropic, for example the Commercial Terms of Service, and also under the Service Specific Terms. While the beta lasts, the feature's endpoints, parameters, and behavior can change, and it might not be suitable for production use.